Everything works on Matteo's own test login, yet a customer running his Windows conferencing add-on cannot dial out and sees 103025. He suspects the problem lies with the customer's Zoom account and not with his code.

The partner-built Zoom plugin's troubleshooting guide for the Zoom Windows Meeting SDK v6.7.2.26830 lists account-level errors that fit. Code 103025 means the account does not support call out, and the remedy is to verify the call out feature. The broader code 103024 means the account does not support the requested feature, so the account's features should be verified.

Two further conditions need outside help. Code 103039 means the account is in the blacklist, and the pair 102016/103014 means the account is restricted. For both, the guide says to contact support. Matteo's next step is to have the customer verify call out.